When a new hire joins a board-game publisher's web team, access to company credentials takes a few days. In the meantime she signs in to Claude Code and the Claude desktop app with her own Pro subscription, figuring that her employer's no-storage agreement with Anthropic follows her work.

It does not follow a personal plan. Legacy zero data retention (Legacy ZDR) excludes Claude consumer products: the Free, Pro, Max, and Ultra plans. The exclusion holds across Claude's web, desktop, and mobile apps, and it also holds when a customer on one of those plans uses Claude Code. For her terminal work to come under the publisher's Legacy ZDR, she needs to run Claude Code with API keys from the publisher's Commercial organization, one under Anthropic's Commercial Terms of Service.